**The second argument of `client.messages().create` for tracing**

`client.messages().create` in the Anthropic Java SDK accepts a `RequestOptions` value after the message parameters. For OpenTelemetry tracing, that value can carry an `OpenTelemetryRequestOptions` object whose `conversationId(...)` tags the trace of this Messages API call. The ID is part of one call's request options rather than a client setting.

```java
var message = client.messages().create(params, RequestOptions.builder()
    .openTelemetry(OpenTelemetryRequestOptions.builder().conversationId("conv_42").build())
    .build());
```